Position decides what a developer-written `assistant` message does in a Claude Messages API request. Between two `user` messages, as below, it is an ordinary earlier turn. Placed last in `messages`, it becomes text for the model to continue, which is called a prefill. Only Claude 4.5 and earlier models that aren't retired on the platform accept one. Their response omits the prefilled words, and the full text is the prefill plus the returned `text`.

```json
"messages": [
  {"role": "user", "content": "Hello, Claude"},
  {"role": "assistant", "content": "Hello!"},
  {"role": "user", "content": "Can you describe LLMs to me?"}
]
```